Aisha administers Slack and Claude for a research lab. She just finished linking Claude to an IAM role, but no channel can use it, and she is considering adding the same role again for each team.

A Claude Tag AWS role connection lives in an access bundle, and Claude uses the role wherever that bundle applies. In the connect dialog she either picks one from the **Access bundle** list or creates one: **New bundle** if the dialog shows it, then a **Bundle name**, then **Create bundle**, followed by **Connect role**. Aisha created a new bundle, and a bundle made in that dialog applies nowhere until she chooses places for it.

Adding the role again won't work, since a role can be connected in one bundle only. She applies that bundle to the channels that need it, within the limits for channels with guests and Slack Connect channels.